An agent for a stock-photo agency reasons about a design brief, calls an image search tool, and then reasons about the matches. The developer, watching the logs, wants to know at which point in this back-and-forth the conversation gets saved for reuse.

In a tool loop with thinking on the Claude API, the history is cached when the application sends the request that has the tool results. For this agent, that is the request carrying the search matches back to Claude. The history cached at that moment includes its thinking blocks, the blocks that hold Claude's reasoning.

Because a thinking block can't have `cache_control`, the breakpoint goes on later content, for example the `tool_result`, and the thinking before it is cached with the rest. Those cached blocks count as input tokens when they're read.